An architect at a design studio's software team plans a WPF app showing live video. He worries about pictures arriving on background threads and wants to see whether the sample he is starting from handles that well.

The Zoom plugin's Windows Video SDK guide, in Anthropic's knowledge-work-plugins repository, reviews the sample ZoomVideoSDK.WPF and credits five practices. Thread safety comes from the `Dispatcher`, WPF's UI threading mechanism, using `CheckAccess()` plus `BeginInvoke`. `BitmapImage.Freeze()` provides cross-thread safety for images. Frames are throttled to 30fps. `LeaveSession` plus `Cleanup` run in `OnClosed` when the window closes. `BitmapCacheOption.OnLoad` gives proper stream handling. The guide shows the Dispatcher pattern as follows:

```csharp
if (!Dispatcher.CheckAccess()) {
    Dispatcher.BeginInvoke(new Action(() => image.Source = e.Frame));
} else {
    image.Source = e.Frame;
}
```